**Fixing a malformed tunnel entry**

An entry such as `Docs_Server: http://docs-mcp.example.corp:8080/mcp` breaks two Claude Enterprise MCP tunnel rules. Capitals and underscores fall outside the permitted name characters, which are hyphens, digits, and lowercase letters. The trailing `/mcp` is a path, and the internal URL must not include one. After both corrections, the entry reads:

```yaml
docs-server: http://docs-mcp.example.corp:8080
```

This single line, a name followed by `scheme://host:port`, is what the tunnel calls a route.